The Agent Proxy is the component that supplies Claude's Asana credential in Claude Tag. It injects the credential at the network boundary, which is outside the sandbox. For the Asana connector, the credential in question is the personal access token that the admin entered in the connect form, created from an Asana seat dedicated to Claude and used for calls to Asana's HTTP API.